**`client.beta.messages.batches.retrieve`**

`client.beta.messages.batches.retrieve(batch_id)` fetches the current state of an existing batch from Anthropic's Message Batches API. The Claude Cookbook's batch processing tutorial (October 8, 2024) uses this Python SDK method, which lives under the client's `beta` namespace. The argument is the ID that the batch received when it was created. The tutorial then reads `processing_status` on the returned object to see whether the batch is `in_progress` or has `ended`.

```python
import anthropic

client = anthropic.Anthropic()
batch_id = "msgbatch_01GgqTz9XzriGNHzTSGZsJJ8"
batch_update = client.beta.messages.batches.retrieve(batch_id)
print(f"Status: {batch_update.processing_status}")
```